**Q: I administer our Claude organization. Is there an API call that shows which plugins people install and actually use?**

Yes. The Claude API's Get Plugin Usage endpoint returns per-plugin install and invocation usage for your organization on a given day:

```
GET /v1/organizations/analytics/plugins?date=2026-03-02
```

Results are paginated and sorted by plugin name. They cover three surfaces: Claude Code, Cowork, and Chat and Cowork unified, which means Cowork's features inside claude.ai chat. The API key you call it with must have the `read:analytics` scope. When reading the rows, note that `third-party` is an aggregate bucket rather than a plugin, and `anthropic-skills` is usually not a plugin that members installed.